# Four profile edits compared in the regulatory-legal plugin

The `/regulatory-legal:customize` skill, part of the regulatory-legal plugin in Anthropic's claude-for-legal GitHub repository, edits a user's regulatory practice profile. Different edits reach different tools. Two skills matter most here: `/reg-feed-watcher`, which sweeps regulator feeds and produces a digest, and `/policy-diff`, which matches new rules against the internal policy library.

| Edit | Result according to the customize skill |
|---|---|
| Add a regulator to the watchlist | `/reg-feed-watcher` sweeps it on the next run, and `/policy-diff` accepts inputs from its rulemaking feed. |
| Ask to drop a regulator | Claude offers the label `[Monitor only]`, which removes the feed from the active digest and keeps it in the archive. |
| Add a policy to the library | `/policy-diff` includes it when matching new rules, and the comment tracker tags comments affecting it. |
| Tighten the materiality threshold | The digest gets shorter, and items below the new threshold drop from the weekly digest while staying searchable. |

Dropping a regulator and tightening the threshold both reduce the digest while leaving the material available, in the archive in one case and through search in the other. The `[Monitor only]` offer follows from a broader instruction that Claude never delete a section of the profile.

Timing and delivery are configured separately from these four edits. Feed configuration covers how often the `/reg-feed-watcher` sweep runs and the digest channel, together with regulator feeds and paid feed connectors. Digest publication cadence sits under Workflow, next to matter workspaces, the open gaps tracker and the comment deadline tracker.